Taking over a hotel group's Zoom phone system with no handover notes, a new operations administrator wants a single export showing who has a line, which locations exist, who holds which role and what plans are in use.

One permission covers those reads, according to the Classic OAuth Scopes reference in the Zoom plugin from Anthropic's knowledge-work-plugins repository. The scope `phone:read:admin` ("View all users' phone information") lists administration APIs such as List phone users, List phone sites, List phone roles, List members in a role, List setting templates, List calling plans and List billing accounts. It also lists List users in directory, List external contacts, List blocked lists, List alert settings with paging query, List SMS campaigns and List an account's Zoom Phone settings. These are absent from the single-user scope `phone:read`, so the admin read scope is the one that fits the export.